Bundling roles inside one another, adding them to the defaults, or attaching them to a group are all ruled out for one kind of role when Keycloak accepts workload authorization grants from self-hosted Claude Managed Agents. The role in question is the realm role added for an MCP server scope. It contains no further roles, and the administrator assigns it on the client scope's **Scope** tab and on agent users' **Role mapping** tabs.